**Sampling parameters and thinking in the Claude API**

Whether the Claude API accepts `temperature`, `top_p` or `top_k` depends on three things, read in order: the API version, the model, and, for four older models, whether thinking is on. A value outside the permitted set is answered with a 400 error.

The API version comes first. Version `2026-10-21` has no place for any of the three parameters on any Claude model, so a request on that version must leave them all out.

Version `2023-06-01` still knows the fields, and there the model matters. Claude 4.7 and later models and Claude Mythos Preview allow one value for `temperature`, which is 1, and one value for `top_p`, which is 0.99. They allow no `top_k`. One trap deserves attention: the description of `top_p` permits 0.99 or more, yet Claude 4.7 and later models return the error for a `top_p` of 1.

Thinking matters only for Claude Opus 4.6, Claude Sonnet 4.6, Claude Opus 4.5 and Claude Haiku 4.5 on `2023-06-01`:

| Parameter | Thinking on | Thinking off |
| --- | --- | --- |
| `temperature` | Only 1 | 0–1 |
| `top_p` | 0.95–1 | 0–1 |
| `top_k` | Not accepted | 0 or more |

A last rule concerns pairs. Sending `temperature` and `top_p` in the same request fails on all the models named above, even when both hold their default values. On Claude Opus 4.7, for example, `temperature` 1 and `top_p` 0.99 are each valid alone and invalid together. `top_k` has no such conflict: where a model accepts it, it can accompany either of the other two.